"You at the back" is the reviewer's role in the Claude Academy course AI Fluency for Scientists (beta). The AI takes on the whole research workflow and drafts the work from start to finish. The scientist's part is to review it. Nothing goes out until it meets the standard that the scientist set, and the scientist is accountable for the work, as in each of the course's five roles.